A UX researcher at an insurance company keeps renaming and shrinking files in her team's design system on claude.ai/design, yet it still won't move to Claude. The reason given has nothing to do with files.

Some reasons a design system can't move from standalone Claude Design need an Owner of the organization to fix them. Two examples are that Design systems is off for the organization, or that the design system owner's role doesn't include design systems. The first is worth checking on Enterprise plans, where design systems are off by default.

Editing rights let her fix problems with files or size, but not these. She should pass the reason to an Owner. Once the Owner has fixed it, the design system has to be moved again.